Diego, a quality lead at a brewery's software team, asked his ticket search to return every piece of data on each ticket, and the query drags. He really needs only a few columns plus each ticket's change history.

In a Jira Cloud search body sent to `/rest/api/3/search/jql`, `fields` controls what is returned. The `jira-api` skill in Anthropic's anthropics/claude-tag-plugins repository gives three choices: `"*all"`, which is slow, `"*navigable"`, or an explicit list. Diego's report suits the explicit list.

Extra data comes through `expand`, a comma-delimited string that can include `changelog`, `renderedFields`, `names`, `schema`, `transitions` and `editmeta`. For history he adds `changelog`:

```json
{"jql":"...","fields":["summary","priority","assignee"],"expand":"changelog"}
```

The `jql` value is his query in JQL, Jira's query syntax, and it needs at least one filter clause.